**Continuing to work while a Claude Code skill runs**

In an interactive terminal session of Claude Code, certain skills don't hold up the conversation by default: their subagent works in the background, and the outcome is delivered once it's done. The same skill invoked from the Desktop app or the chat panel of the VS Code extension may go to the background or may run within the invoking turn. This applies to forked skills, those whose frontmatter contains `context: fork`.